`MailboxSettings.Read` is an optional read scope for the local Microsoft 365 connector in Claude Desktop. It allows the connector to read the time zone of the user's mailbox, so that dates in requests follow the user's local time rather than UTC. Because it is outside the standard read set, an administrator lists it in the connector's `scope` field, together with the standard scopes to keep, and consents to it on the app registration.